Retrieving an assistant-generated chat file from a shell takes one request to the Claude API's Compliance API. Set `CLAUDE_GEN_FILE_ID` to an id from `chat_messages[].generated_files[].id`, as returned by `GET /v1/compliance/apps/chats/{claude_chat_id}/messages`, and put your key in `ANTHROPIC_COMPLIANCE_API_KEY`. The file's binary content then comes back from the generated-file download endpoint through this curl command:

```bash
curl https://api.anthropic.com/v1/compliance/apps/chats/generated-files/$CLAUDE_GEN_FILE_ID/content \
    -H 'anthropic-version: 2026-10-21' \
    -H "Authorization: Bearer $ANTHROPIC_COMPLIANCE_API_KEY"
```